**Five mistaken assumptions about running EFS for other companies**

These corrections apply to platforms that provide Enterprise Frontier Safeguards (EFS) to their customers.

*"An approved customer stays approved."* Anthropic may withdraw the approval and afterward refuse the customer's requests in a workspace with EFS on. Routine checks after onboarding reveal this before failed requests would.

*"Status change events make polling unnecessary."* Events let you look earlier, but certain changes never trigger one. Keep retrieving each customer's user profile on a schedule and reading `programs.efs`, written `Programs.Efs` in C# and Go.

*"Dropping off the eligibility list ends a customer's eligibility."* What counts is whether the customer was eligible at the time you first served them with EFS. If so, they remain eligible after leaving the list, unless Anthropic tells you something different. The newest version of the list matters for customers who don't yet carry your eligibility mark, so check for updates and apply them there.

*"We can answer any customer's Safety Case."* Customers who hold their own bucket handle the review of their own Safety Cases, and you cannot respond to them. You are nonetheless their contact on the subject. Pointing them to the EFS FAQ won't settle it, as the FAQ leaves out companies that get EFS through you.

*"Customers see their own Access Transparency records."* The records arrive in your Compliance API Activity Feed; they aren't sent directly to customers. There is also a gap: on Claude Platform, safety data in a bucket currently generates no such record, which means a customer's Sealed Safety Data has none.